A medical writer needs a paragraph spelling out what a site doctor should put in the write-up after something unforeseen and risky happens in a trial.

Section 8.4.2 of the NIH/FDA protocol template in Anthropic's clinical-trial-protocol skill (anthropics/healthcare repository) offers example text, provided as a guide to customize. In it, the investigator reports unanticipated problems (UPs) to the reviewing Institutional Review Board (IRB) and to the Data Coordinating Center (DCC)/lead principal investigator (PI). The report includes four things:

- Protocol identifying information: protocol title and number, PI's name, and the IRB project number.
- A detailed description of the event, incident, experience, or outcome.
- An explanation of the basis for determining that it represents a UP.
- A description of any protocol changes or other corrective actions taken or proposed in response.

The writer can incorporate this wording as written or tailor it to the trial.